# Code review: a `gateway.yaml` change for the Claude apps gateway

The pull request moves the Claude apps gateway behind a load balancer on Kubernetes. These are the lines under review:

```yaml
listen:
  host: 0.0.0.0
  trusted_proxies:
    - 10.0.0.0/8
```

```yaml
postgres_url: postgres://gw:${file:/run/secrets/pg}@db.internal/gateway
```

**Comment 1, blocking: `public_url` is missing.** `0.0.0.0` isn't a loopback address, so boot will fail. You mentioned that the load balancer forwards the hostname, but the gateway refuses to derive its origin from `X-Forwarded-*` headers because a client can spoof them. Add the external `https://` origin. It is used to construct the identity provider's `redirect_uri` and the discovery metadata, and we'll need it to enable telemetry as well.

**Comment 2, blocking: `trusted_proxies` is too wide.** This field lists the CIDRs or IPs of frontends whose `X-Forwarded-For` header the gateway believes, and the resulting client IP feeds per-IP rate limiting and audit. Our developers connect from inside `10.0.0.0/8`, and the list must not contain any address or range that developers connect from. Narrow it to the load balancer. Also confirm that the load balancer appends the address of every connection it receives. If it only relays the header as developers send it, it doesn't qualify, since the last entry it passes on has to be one that no developer wrote.

**Comment 3, blocking: the password reference won't expand.** A file reference suits a Kubernetes Secret volume mount, but `${file:/path}` works only as a field's entire value. Remove it from `postgres_url` and use `store.password`.

Suggested result for the changed fields:

```yaml
listen:
  host: 0.0.0.0
  public_url: https://gateway.example.com
  trusted_proxies:
    - 10.20.0.0/28
store:
  password: ${file:/run/secrets/pg}
```